**I'm filling out an internal model inventory, and it has a field for "training data through" and another for "knowledge good until". What goes in each for Claude Opus 4.7?**

Enter January 2026 in both. For Claude Opus 4.7, the training data cutoff is January 2026 and the reliable knowledge cutoff is January 2026 as well.

Your second field corresponds to the reliable knowledge cutoff, which is the date through which the model's knowledge is most extensive and reliable. Don't use the release date for either entry. Claude Opus 4.7 was released on April 16, 2026, about three months after both cutoffs, so that date belongs in a separate release column if your inventory has one.